# Troubleshooting the Code session sandbox (Claude Desktop, Claude for Government)

On macOS and Linux, shell commands in Code sessions run in an operating-system-level sandbox.

**Symptom: shell commands on Linux run outside the sandbox.**
Check for the `bubblewrap` and `socat` packages. The sandbox requires both on each workstation, and commands can run outside it, as on Windows, if either is absent or the sandbox cannot start.

**Symptom: shell commands fail with a `bwrap` error.**
This can happen in container-based Linux environments, such as cloud development workspaces, where the sandbox can fail to start. On the Config page, open the **Claude Code** section, go to **Advanced settings**, and set **Shell command sandbox** to **Off** at the level covering the affected members, such as a directory group. The change has these consequences:

- It applies to those members on every device, not only in containers, and to their Claude Code command-line tool sessions.
- It reaches Code sessions where the organization's Claude Code settings do.
- Commands then run unsandboxed under the permission mode the user selects, and **Allowed network hosts** and **Allowed workspace folders** stop confining what they reach or change.

**Symptom: git cannot sign a commit.**
A sandboxed command cannot reach a local agent through a socket, which affects keys held in an SSH agent or a hardware-backed key manager. On macOS, the user can add the agent's socket path to `sandbox.network.allowUnixSockets` in their Claude Code settings file, and the command stays inside the sandbox. From then on, every sandboxed command in that user's Code sessions can ask the agent to sign or authenticate.